**Invariants I1 and I2 in validate-plugins**

I1 and I2 are two of the invariants, or policy rules, that the `validate-plugins` action in anthropics/claude-plugins-community applies to a Claude plugin marketplace file. I1 requires the `plugins[]` array to be alpha-sorted by `name`. I2 forbids duplicate `name` values. With the default `warn-invariants` input of `"I1 I3 I5 I8"`, an I1 violation is treated as a warning instead of an error, while I2 is not on that list.